**Checking which services Claude can reach from a Slack channel**

To find out what Claude Tag has access to in a particular channel, open that channel's Configure page and switch to the **Tools and access** tab. The services reachable from the channel appear under **Connections**, with allowed domains shown as well if there are any. Treat these two lists as a reference only, because neither can be edited from this page; a channel's connections are set by an admin.